Personal, service account, and workspace keys differ in the identity that they present to the Claude API. A personal Developer API key acts as the person who owns it, with the roles that person holds. A service account key takes on the identity of its service account. The workspace key, which is the legacy type, acts as no one at all. You pick among them in the Claude Console through **Linked account**: yourself, a service account, or **Not linked**.